Rafael writes a weekly operations summary for an accounting firm. One line says that a team lost access to five shared Claude skills, yet he can find only three skill IDs in the record, and he suspects missing data.

The record is a `group_skill_shares_revoked` activity from the Claude Compliance API feed (`GET /v1/compliance/activities`). It means that an RBAC (role-based access control) group's skill shares in one organization were revoked in bulk, with `group_id` identifying the group. Despite the name, it covers plugins too: `revoked_count` is the number of distinct skills and plugins whose share with the group was revoked, equal to the combined size of the `skill_ids` and `plugin_ids` arrays.

In Rafael's case, three entries in `skill_ids` plus two in `plugin_ids` make a `revoked_count` of 5. He rewrites the line to report skills and plugins separately, reading each optional array.